A conference-agenda builder validates outgoing tool results with a schema that permits exactly one piece of text per result. That rule held until the team added web browsing and needed to send a status line along with tab details.

The schema has to loosen for Claude Platform's browser use tool (`browser_toolset_20260801`). The `content` of a `tool_result` is an array, and it can mix block types. A result for the `navigate` member tool can hold a text block followed by a `browser_state` block describing the loaded tab:

```json
"content": [
  { "type": "text", "text": "Navigated to https://example.com/docs" },
  {
    "type": "browser_state",
    "tabs": [
      { "tab_id": "tab-1", "title": "Documentation", "url": "https://example.com/docs", "active": true }
    ]
  }
]
```

The `read_page` member is simpler: its result is returned as text, in which every element carries a reference such as `[ref_1]`.